**I used to set `budget_tokens` to control thinking. Is that how Claude Opus 4.7 works too?**

You're describing extended thinking, the manual `budget_tokens` mode found on earlier models. The thinking mode listed for Claude Opus 4.7 is adaptive thinking. With adaptive thinking, the model itself decides how much to think, and you steer that decision with the effort parameter. On the Claude API, effort defaults to `high` for Claude Opus 4.7, so that is the level that applies when you don't set one. Defaults vary across models: Claude Opus 5.6, the current Opus model, defaults to `medium` effort on the Claude API.